Converse and InvokeModel are the APIs of Amazon Bedrock's `bedrock-runtime` integration, and their payloads don't carry over to Claude Platform on AWS, the Anthropic-operated service reached through an AWS account. A team migrating from either API rewrites the requests it sends and the responses it reads into the Messages API format. Streaming changes too. `bedrock-runtime` delivers streamed output as AWS EventStream, while Claude Platform on AWS delivers it as SSE (server-sent events), matching the Claude API.